**Surely the cheaper Claude models get a smaller context window? I need long inputs on a tight budget.**

In the current lineup they don't. Claude Fable 5.2, Claude Opus 5.6, Claude Sonnet 5.6 and Claude Haiku 5.5 each have a 1M-token context window and a 128K max output on the synchronous Messages API. What varies is the base price per million tokens:

| Model | Input | Output |
| :-- | :-- | :-- |
| Claude Fable 5.2 | $8 | $40 |
| Claude Opus 5.6 | $4 | $20 |
| Claude Sonnet 5.6 | $2 | $10 |
| Claude Haiku 5.5 | from $0.10 | from $0.50 |

The Claude Haiku 5.5 figures are starting prices, so check the full price list before budgeting. Batch API requests are 50% off.